Section 6, Study Intervention, has a target of about 1,000 lines in Step 3 of the clinical-trial-protocol skill, found in Anthropic's anthropics/healthcare repository. The section varies with the complexity of the intervention. Within it, subsection 6.1, Study Intervention(s) Administration, has a target of 300 lines and comes in two versions: one for devices and one for drugs/biologics.